Retiring a transport, a capability, a schema type, a protocol message or a normative behavioral requirement from the Model Context Protocol (MCP) core specification is subject to a formal feature lifecycle policy. Retiring an API that is specific to one SDK is not, and neither is changing a registry policy. How the specification document moves through Draft, Current and Final is a separate matter handled by the MCP versioning guide. The policy that draws this boundary is SEP-2596, created on 2026-04-17.